**Carrying memo setup over to the next question**

After finishing one legal research memo in Claude Cowork, a lawyer will usually have another question to research and will want the same format, instructions and memory in place. Those three remain attached when the working folder, added earlier in the Claude desktop app, is saved as a project.